**A "resumed" toast that only sometimes appears**

A telecom's support tool has an agent cluster a month of tickets. It pops up "Back to work" whenever the job continues. The message shows after a manager lifts the spending cap, yet it may not show after someone interrupts the session and carries on.

The tool listens for `workflow_run.status_running` in Claude Managed Agents (beta), where a workflow run is the background execution of an agent-written, multi-agent program. The event arrives when a run starts its work and each time it resumes after a pause at the session's budget. A resume after an interrupt might not send it, so the interface can't depend on it there.

Two timing details matter at the start as well. The first `workflow_run.status_running` can come a while after `workflow_run.created`, and a run that starts idle might get `workflow_run.status_idle` first.